**Review comments on a draft SSO rollout plan for a Claude Enterprise organization**

The draft under review reads:

> Monday morning: verify the domain and enable single sign-on (SSO) with "Require SSO for Claude" on. Monday afternoon: email the employees who get seats. Later: set up user provisioning and merge the Claude Console organization.

*Order of work.* Testing, communication and planning belong before domain verification and SSO are enabled, and this draft starts with the switch itself. Any prerequisite steps, such as merging organizations, should also be complete before SSO setup begins. A merge, which links another organization to the parent organization that stores shared SSO settings, does need verified domains first, so place it after verification and ahead of SSO.

*Audience of the email.* The recommendation is to notify all employees about the upcoming migration, with a clear timeline for the change. The draft reaches only some of them, and only afterward.

*Missing warning.* Because SSO will be enforced, employees who won't be added to the SSO application will find their existing Free, Pro, Team, Max or Ultra accounts on the domain inaccessible. Advise them in advance to save or export their conversation history.

*Timing and support.* Choose a time that minimizes disruption, and check whether Monday morning qualifies. The draft also needs an IT team prepared to support employees and a clear process for granting access to authorized users.

*Provisioning.* Provisioning controls how users are added to the organization, with invite only, JIT and SCIM available on Enterprise plans. If possible, implement it at the same time as SSO instead of deferring it.